A marketplace credential helper, the executable at `credentialHelper` in a Claude Desktop on 3P plugin marketplace entry, can print a flat JSON object of HTTP headers to stdout:

```json
{"Authorization": "Bearer …", "X-Tenant": "acme"}
```

This form is for `url` marketplaces only. Claude Desktop sends every header in the object on each request to that marketplace. The `{"token": …}` object that an inference credential helper prints doesn't work as output from a marketplace helper.